A bug report lands on a nonprofit's volunteer-coordination assistant: "Notion link broken, no tool call in the logs." The tester had typed "how do Notion databases work?" and received a plain answer. The assistant uses `claude-sonnet-5-6` with a remote Notion tool server attached.

Nothing is broken. The server is attached through the MCP connector, a beta Messages API feature for remote Model Context Protocol (MCP) servers. On the connector's supported models, `claude-sonnet-5-6` among them, Claude does not call an MCP tool for general knowledge questions about a connected service. A question about how Notion databases work is general knowledge, so it is answered directly.

A better test asks about the user's own content. "What's in my Projects database?" triggers the tool. The developer swaps that question into the test plan and closes the report.